Tamara runs a frontend team and wants to log every time Claude stops mid-task to offer her developers a set of choices, such as which framework to use. She needs to know what data such a moment carries.

In Claude Code, those choices come from the `AskUserQuestion` tool, which asks the user one to four multiple-choice questions. A `PreToolUse` hook, a handler that runs before a tool call, can match that tool and read `tool_input.questions`. Each item in the array has a `question` string, a short `header`, an `options` array, and an optional `multiSelect` flag. The options carry a `label` and a `description`:

```json
[{"question": "Which framework?", "header": "Framework",
  "options": [
    {"label": "React", "description": "Component library"},
    {"label": "Vue", "description": "Progressive framework"}],
  "multiSelect": false}]
```

Her logging script can loop over the array and record each question with its labels, treating a missing `multiSelect` as normal because the flag is optional.